For Enterprise Frontier Safeguards (EFS, in beta), the Anthropic account team is the route to internal use on Claude Platform on AWS and Claude Models on Google Cloud (Anthropic managed) when a company serves customers from a separate organization. The application itself comes from the customer-serving organization. The internal organization does not open the Verification Portal, Anthropic's site for applying to programs; the company contacts its account team about it.